No open enforcement actions, no visible attestations, and one timestamp for both creation and last modification: that is how the freshly registered customer looks in Anthropic's example for the beta `POST /v1/user_profiles` endpoint of the Claude API. In field terms, it reads `"enforcement_actions": []`, `"enforcement_status": "unrestricted"` and `"policy_attestations": {}`, with `created_at` and `updated_at` both `2026-03-15T10:00:00Z`. The example sends no beta header. That matters, because reading attestations requires `platform-efs-attestation-2026-11-05`, and `enforcement_status` is absent under `user-profiles-2026-09-04` and earlier headers.